Staff at a landscaping company still see the old job-scheduling integration listed in Claude, although the breached link behind it has been shut down. The engineer who stopped the containers isn't sure whose job it is to clear those entries.

Those entries are custom connectors, and removing them after a compromise of an MCP tunnel in Claude Enterprise falls to an Owner (Owner or Primary Owner). The Owner opens **Organization settings > Connectors** at https://claude.ai/admin-settings/connectors and removes each custom connector that points at the tunnel domain. If this tunnel's connectors are already removed, the step is skipped.

The step applies only to a tunnel that has been archived. Archiving is permanent, so the connectors are added again later with new URLs, once the replacement tunnel is set up.